After upgrading a library, a museum's web developer, Hana, finds that the short methods she used to add tools, resources and prompts to her collection server are gone. She wants to know what took their place.

Version 2 of the MCP (Model Context Protocol) TypeScript SDK removed three v1 methods. Each has a replacement whose name begins with `register`:

| Removed v1 method | v2 replacement |
|---|---|
| `server.tool(...)` | `registerTool` |
| `server.resource(...)` | `registerResource` |
| `server.prompt(...)` | `registerPrompt` |

The v1-to-v2 table in Anthropic's mcp-builder skill marks the old three as removed, so Hana has to rewrite every call. For tools, v2's `server.registerTool` takes a tool name, a config object with fields such as `title`, `description` and `inputSchema`, and an async handler. The guide says to register everything inside the `createServer()` factory function.